**A cloud backend with both web tools and a pricier fast model**

If self-hosted Claude Managed Agents needs searching, fetching, and async tools from a provider other than the Claude API, Microsoft Foundry covers `web_search`, `web_fetch`, and async tools. Speed comes with a catch. You get it by using a dedicated model that costs more than the standard price and handles all of its requests in fast mode. Adding `fast_supported` to the regular `claude-opus-5-5` entry is no shortcut, since agents asking for fast mode would fail on each turn. The `inference.provider` value for this backend is `foundry`.